A freelance game programmer, Tomasz, moves between client repositories. Several contain an `AGENTS.md` written for a different workflow, and he wants Claude Code to ignore those files and load only `CLAUDE.md`, even in a repository that has none.

The built-in agents-md plugin is what brings `AGENTS.md` into Claude Code, and its `instructionFiles` option has a value for this. With `claude-md`, only `CLAUDE.md` is loaded, the Claude Code engine does that loading itself, and the plugin adds nothing.

Tomasz can pick the value in the `/config` row "Project instructions" or write it into `~/.claude/settings.json`:

```json
{
  "pluginConfigs": {
    "agents-md@builtin": {
      "options": { "instructionFiles": "claude-md" }
    }
  }
}
```

He has to set it, because the default is `claude-md-or-agents-md`, which would load `AGENTS.md` in a project that has no instruction files of its own.